**Q: I approved a connector tool yesterday, and today my scheduled task is asking again. How do I make it run unattended?**

Each scheduled run in Claude Desktop on third-party (3P) is a new session, so an approval for that run alone ends with it. Answer the connector tool prompt once with the option that lasts:

- In the Claude tab: **Allow for all scheduled runs**
- In the Code tab: **Always allow**
- Under an administrator's time limit: an option such as **Allow for 7 days**

If no lasting option appears, your administrator's `toolPolicy` may set that tool to `"ask"`. Such a tool has no lasting option, so every run in which Claude calls it waits for you.